**Questions and answers: fake results and async tools on Claude Platform**

*What changes when a tool is async?*
Its result can enter the conversation long after the call that requested it. That gap improves the odds for prompt injection, where planted text is made to pass as a tool's result. Picture an agent waiting on a refund approval while a different tool returns a customer's email worded like that approval. Should Claude believe it, with no other check in place, the refund is paid.

*Will the Claude API filter out such look-alike text?*
No. During a running call, Claude sometimes takes text in another tool's output to be the real result, and the API can't stop this. Plan for it in the application.

*My application sends results only in `tool_result` blocks. Is text in a `user` message therefore harmless?*
It isn't. A log that a user pastes or a message that the application relays can also be mistaken by Claude for the running call's result. Claude's interpretation of such text shouldn't be what holds a risky step back.

*Claude ended its turn, I sent a `user` message holding only late results, and Claude then made a risky call. Did the user approve it?*
They did not. A late result is one delivered after its call, later in the conversation. A message made up only of late results has the `user` role, but the user didn't write it, so it doesn't count as approval of the risky call in Claude's next response.

*If my own code checks approvals, is any risk left?*
Some remains. Tool output can't get past those checks, yet it can still influence which approved step or listed value Claude picks, and when. Distrusting tool output, labeling third-party text and escaping angle brackets reduce that risk without eliminating it.